**Q: Starting a new product that launches in spring 2027. We prototyped on Claude Opus 4.5 and like it. Any reason not to ship on it?**

There is a firm one: Claude Opus 4.5 is deprecated and retires on Jan 22, 2027, before your launch. The model goes by the alias `claude-opus-4-5` and the full ID `claude-opus-4-5-20251101`, so search your prototype for both strings.

That date holds for the Claude API, Claude Platform on AWS, Claude Models on Google Cloud (Anthropic managed) and Microsoft Foundry. Amazon Bedrock and Claude Models on Google Cloud (Google managed) set their own schedules, so Jan 22, 2027 is not necessarily the date there. The suggested replacement is the current Opus, Claude Opus 5.6 (`claude-opus-5-6`).